For help with Pact and PactFlow contract testing, the Claude marketplace carries a plugin presented as an expert assistant on the subject. Specialized agents in it generate pact tests and review them, and its scope takes in OpenAPI spec parsing, the Drift CLI, BDCT (short for Bi-Directional Contract Testing), can-i-deploy, provider verification and consumer-driven contracts. That plugin is named Swagger Contract Testing, and its page is claude.com/marketplace/plugins/swagger-contract-testing.